Fundraise Up for Organizations, listed among the plugins in the Claude marketplace, covers two AI-related kinds of reporting, according to Fundraise Up's listing. The first is measuring the contribution of Fundraise Up's own AI features. The second is following donations that were made or referred by AI assistants. The listing mentions both alongside the general exploration of fundraising results.